**Q: I figured Coinversa Pulse had maybe one token tool for prediction markets. Is HIP-4 support that thin?**

It is broader than that. Coinversa Pulse, a Claude marketplace plugin for Hyperliquid data, covers HIP-4 prediction and outcome markets, and its listed tools include twelve with the `hip4_` prefix: `hip4_cross_product_overlap`, `hip4_daily_volume`, `hip4_most_active`, `hip4_outcome`, `hip4_outcome_recent_trades`, `hip4_outcome_summary`, `hip4_outcomes`, `hip4_perp_position_context`, `hip4_questions`, `hip4_recent_settlements`, `hip4_top_traders` and `hip4_trader_outcomes`. Note that `hip4_outcome` and `hip4_outcomes` are two separate tools. Like the rest of the plugin's more than 100 tools, these are read-only according to the listing.